**Lifecycle of one proposed promotion in the Claude for commerce merchant agent**

The merchant agent in the open-source Claude for commerce blueprint assists store operators. This trace follows a promotion from request to effect. Listing updates, price changes, inventory actions and campaigns take the same route.

**1. Request.** An operator asks for a promotion on winter jackets. The agent recommends one that fits within the store's guardrails, which are the store's limits on changes, and attaches a margin preview.

**2. Staging.** The proposal becomes a *staged change*: a write that is recorded but not yet in effect. The server generates its ID. Guardrails are checked here for the first time. They include promotion depth, maximum price move, restock size, campaign budget and protected fields.

**3. Review.** The operator sees the staged change as a preview card. Nothing in the store has changed yet.

**4. Approval.** The operator replies "looks good, go ahead" in the chat. That message has no approving power. A person has to act outside the conversation: by pressing a merchant portal button on the Messages API implementation, by answering a confirmation prompt in the Claude Agent SDK console, or through the always-ask permission policy set on the apply tool in Claude Managed Agents.

**5. Apply.** The guardrails are checked a second time as the change is applied.

At no step does the merchant agent finish the write alone. The blueprint's customer-facing shopping agent is limited in a comparable way, by different means: its backend interface has no method that places an order or moves money.